**Drafting from Slack versus filing a ticket**

A team that only wants a memo, outline or reply written from its Slack messages has nothing to connect first, because the discussion is enough material for Claude to work from. Getting a ticket filed from the draft is the case where an outside tool matters. For that, the channel uses an issue-tracking connection such as Jira, Asana or Linear. In Claude Tag this connection is optional for artifact creation, and everything based purely on Slack content works without it.